**A tightened IAM policy changed nothing on one Console page (Claude Platform on AWS)**

Imagine an administrator narrows a role's IAM permissions and finds that a particular Claude Console page still loads its data. On Claude Platform on AWS, the explanation can lie in the route that the page's requests take. Traffic that travels straight to Anthropic is never tested against IAM actions. Those checks apply only to reads and writes that pass through the AWS gateway, whether that covers a whole page or just part of one.